**Steps for sending an MCP prompt in Claude Code**

Sending a saved message from an MCP server takes four actions in Claude Code. Open the list of commands with `/`. Select the prompt using Tab, which completes its full name on the input line. Write the value of its argument after the name. Press Enter to run it. For a prompt that books a team meeting on March 1, 2027, from a server named `rooms`, the finished line is `/mcp__rooms__book_team_meeting 2027-03-01`.